# How to move a Helm MCP tunnel install to a new connect token Secret

Use these steps on a Claude Enterprise MCP tunnel installed with Helm when its connect token, the credential the cluster connects with, has leaked and you store that token yourself. The commands assume the install name `mcp-tunnel`; substitute your own name if it differs.

1. Write down the Secret name currently set in `tunnel.connectTokenSecret` in your values.

2. Put the replacement token in a new Secret. The command reads the token silently, pipes it through stdin, and stores it under the key `connect-token`. `kubectl` prints the name of the Secret it creates.

```bash
(
  printf 'Connect token: '; read -rs TOKEN; echo
  [ -n "$TOKEN" ] && printf %s "$TOKEN" |
    kubectl -n mcp-tunnel create secret generic "tunnel-connect-$(date +%Y%m%d%H%M)" \
      --from-file=connect-token=/dev/stdin
)
```

3. Set `tunnel.connectTokenSecret` to the printed name and apply the change. Wait until the old pods are gone and each new pod is Ready, which means connected to Anthropic.

4. Print the Secret that each pod reads its token from:

```bash
kubectl -n mcp-tunnel get pods -l app.kubernetes.io/instance=mcp-tunnel,app.kubernetes.io/component=gateway \
  -o jsonpath='{..env[?(@.name=="TUNNEL_TOKEN")].valueFrom.secretKeyRef.name}'
```

Go on only if the new name appears and no other name does.

5. Delete the Secret you wrote down in step 1. Leave the `mcp-tunnel` Secret in place.

The old Secret contains the leaked token, so from step 3 onward, don't point `tunnel.connectTokenSecret` at the old name again and don't roll back to a revision that names it.